The monitoring view of a bike-rental support bot is cluttered. Besides answering riders, the Python service runs a background job that rewrites station descriptions with Claude, and those records bury the rider conversations that the developer cares about. He has been filtering them out by hand.

With the Anthropic Python SDK, OpenTelemetry spans (the records of traced calls) can be turned off for one client. Creating it with `Anthropic(open_telemetry=False)` does this. The setting applies to that client only, so the background job gets its own client while the rider-facing one stays traced through the tracer provider registered with `trace.set_tracer_provider(provider)`.

```python
from anthropic import Anthropic

client = Anthropic()                            # rider chats, traced
quiet_client = Anthropic(open_telemetry=False)  # background job, no spans

message = quiet_client.messages.create(
    model="claude-opus-5-6",
    max_tokens=1024,
    messages=[{"role": "user", "content": "Rewrite this station description: ..."}],
)
```